Years ago, a theater's ticketing backend standardized on its own small HTTP wrapper, and its Claude API requests go through that wrapper too, with no Anthropic SDK involved. The team traces each booking and wants Claude's side of the request attached to the booking that caused it.

When Java code reaches the Claude API over raw HTTP or through another client, it connects API spans to its own OpenTelemetry traces by injecting the active span's trace context into the request headers. A span records one operation, and the trace context identifies the trace that the span belongs to.

```java
W3CTraceContextPropagator.getInstance()
    .inject(Context.current(), requestBuilder, HttpRequest.Builder::header);
```

`Context.current()` supplies the context of the active span, `requestBuilder` is the `HttpRequest.Builder` for the outgoing request, and `HttpRequest.Builder::header` is the method used to write the headers. The wrapper runs this line while the booking span is active, before it builds the request.